Two safeguards in `/claude-api latency-optimize`, the claude-api skill's latency workflow, protect a project while experiments are under way. First, a setting that is only being measured is kept in a test runner or behind a flag. Second, the workflow asks the user before it commits anything or switches branches. Both apply to any Claude API application it works on, however the user has chosen to run the session.